A 421 response through a Claude Enterprise MCP tunnel is fixed in the MCP server's settings. Take the route's internal URL, copy its host together with its port, for example `docs-mcp.example.corp:8080`, and enter that among the server's allowed hosts. The server answered 421 because it didn't accept that pair, which reached it in the `Host` header. Research preview tunnels are covered by this fix from release 3.0.0.